While reviewing a teammate's change to a practice shop, a backend developer edits one order and notices that a second order changes with it. Is that acceptable? In tinyshop, the made-up shop in Anthropic's claude-cookbooks repository, `RULES.md` forbids it. Rule 5 states: "Each order owns its data. Changing one order never changes another."

Two neighboring rules give her more to check in the same change. Rule 4 says that merging line items never loses quantity, so she should compare the total quantity before and after a merge. Rule 6 says that every change of an order's status writes exactly one audit entry that names who did it. She can move an order from one status to another and count the new entries. Zero entries, two entries, or an entry without the person's name each break the rule.